A warehouse assistant has long had its own `find` tool for locating stock on shelves. Adding web access for carrier sites brings in another `find`, and the developer is about to rename the old one everywhere.

No rename is needed. With the browser use tool (`browser_toolset_20260801` on the Messages API, here with `claude-sonnet-5-5`), a custom tool or a computer toolset member can share a name with a browser member, `screenshot` being another example. The `toolset_name` field on Claude's calls tells them apart, and it's `"browser"` for browser calls. The application checks it before the name, as in this Python routing over a `tool_use` block held as a dict, using the app's own helpers:

```python
if block.get("toolset_name") == "browser":
    result = run_browser_member(block["name"], block["input"])
else:
    result = run_other_tool(block["name"], block["input"])
```

Two limits apply: a request can contain only one browser toolset entry, and no other entry can be named `browser`.